An engineering manager at a newsroom sees only one daily total for Claude API spending and wants to know which model and what kind of tokens produced it. The team's job calls the legacy Get Cost Report endpoint, `GET /v1/organizations/cost_report`, where setting `group_by[]` to `description` fills in most of that detail. These fields come from an example token cost item:

```json
{
  "context_window": "0-200k",
  "cost_type": "tokens",
  "description": "Claude Opus 5.5 Usage - Input Tokens",
  "inference_geo": "global",
  "model": "claude-opus-5-5",
  "service_tier": "standard",
  "speed": "standard",
  "token_type": "cache_creation.ephemeral_1h_input_tokens"
}
```

The item is a token cost for Claude Opus 5.5 at the standard tier and speed. Without grouping by description, `context_window`, `cost_type`, `description`, `model`, `service_tier`, `speed` and `token_type` are `null`. `inference_geo` is always `null` if not grouping by inference geo. New integrations should use `GET /v1/organizations/analytics/cost`.